**Vault storage for tokens from other services**

A vault in Claude Managed Agents (beta) should hold the third-party token itself, already obtained by the developer's application. The alternative is to store a secret and let sandbox code use it to request the token. That defeats the protection, because the token in the response comes back unredacted and code in the sandbox can read it.